**Letting customers cover their own Claude usage**

Picture a writing tool whose business customers already have Claude organizations, and whose maker wants each customer's API usage charged there. The maker sends each customer to approve the tool's OAuth app once. Approval ties the customer's organization to a user profile, the maker's own record for that customer, and later requests can be billed across that connection. Claude Platform calls this feature Linked billing. It is a beta on the Claude API, so endpoints, parameters and behavior can still change.